People invited by email (beta) to a Claude artifact all lose access when the artifact is deleted. Restricting the artifact without deleting it has a result that varies by plan. A Pro, Max, or Ultra user who restricts it leaves invitees able to open it as before. A Team or Enterprise user who does the same removes both the access and the invitations of everyone invited from outside the organization. The setting in question is "Only you," chosen under Who has access after clicking "Share."